**Anatomy of an appendix row in the earnings-preview-single skill**

Every earnings preview written under the earnings-preview-single skill, from the S&P Global plugin in anthropics/financial-services, must end with an appendix table that may not be skipped or abbreviated. It covers all claims in the report, including non-numeric ones. A row has four cells.

**Ref #** is a sequential ID such as `ref-1` or `ref-2`. The row carries `id="ref-N"`, and the matching number in the report body is wrapped in `<a href="#ref-N">` so that a click scrolls to the row. The skill counts the report as incomplete if any number lacks that link.

**Fact** is a readable label, for example "Q3 FY2026 Revenue" or "Management flagged tariff headwinds".

**Value** repeats the figure exactly as the report displays it. For a non-numeric fact it is blank or "N/A".

**Source & Derivation** needs a specific source. For raw financial data from S&P Capital IQ, it names the MCP function (the data tool call) and its key parameters:

```
S&P Capital IQ — [function_name](identifier='[TICKER]', line_item='[item]', period_type='[type]', period='[Q# FY####]')
```

Writing only "S&P Capital IQ" is forbidden, because the reader must know which data point from which call produced the number. The skill's Walmart examples use three functions:

```
S&P Capital IQ — get_financial_line_item_from_identifiers(identifier='WMT', line_item='revenue', period_type='quarterly', period='Q3 FY2026')
S&P Capital IQ — get_prices_from_identifiers(identifier='WMT', periodicity='day')
S&P Capital IQ — get_capitalization_from_identifiers(identifier='WMT', capitalization='market_cap')
```

A fourth example repeats the first function with `line_item='diluted_eps'`.